Volunteers maintaining an open-source budgeting tool phrase requests unpredictably. One says "look at this .xlsx", another says "tabular data", and a third asks for help describing staged changes. The maintainer wants Claude to pick the right instruction set each time.

Agent Skills on Claude Platform are selected through the `description` field in each Skill's `SKILL.md` frontmatter. Effective descriptions name key terms in their "Use when" trigger clause. An Excel analysis Skill lists file types:

```yaml
description: Analyze Excel spreadsheets, create pivot tables, generate charts. Use when analyzing Excel files, spreadsheets, tabular data, or .xlsx files.
```

A Git commit helper Skill names user requests instead:

```yaml
description: Generate descriptive commit messages by analyzing git diffs. Use when the user asks for help writing commit messages or reviewing staged changes.
```